An engineer evaluating an olympiad-solving agent worries that, once given tools, it will find the answer online and inflate the results.

The math-olympiad skill in anthropics/claude-plugins-official forbids this in deep mode, its untimed single-agent stage. Bash and Python are allowed for bounded local computation; WebFetch, WebSearch and any network access are never allowed. The skill calls finding the solution on AoPS or a blog cheating, which reveals nothing about its actual capability. This notice goes at the top of the deep-mode prompt:

```
NO WEB ACCESS. Do not use WebFetch, WebSearch, or any tool that touches the internet. Do not look up this problem, its solution, or related problems. You are solving this yourself — the only allowed computation is local (Bash/Python for mod-k arithmetic, small-case enumeration n≤10, symbolic identity checks). If you invoke a web tool, the proof is void.
```